**Q: Do I have to supply machines for Claude Managed Agents, or does Anthropic give the agent somewhere to work?**

Either is possible, and you make the choice in the environment, the configuration that determines where sessions run. The first option is a cloud sandbox managed by Anthropic. It is secure, comes with preinstalled packages and has network access, so you provide no machines. The second option is a self-hosted sandbox, which runs on infrastructure you control and suits compliance or data-residency requirements. When you start a session, it references the environment you created along with the agent. Claude Managed Agents is in beta, and both cloud and self-hosted sandboxes can be used without applying to join it.